A marketing analyst, Sofia, maintains a small script that asks Claude for product descriptions. The text comes back vague and in a different shape each run, so she keeps adding capital letters and exclamation marks to her instructions.

The "Prompt engineering techniques" module of the Claude Academy course "Building with the Claude API" is the part that deals with how instructions to Claude are written. It opens with a lesson called Prompt engineering and then teaches four techniques, one lesson each: Being clear and direct, Being specific, Structure with XML tags, and Providing examples. The first two speak to her vague results, and she can take the lessons on XML tags and examples next. A "Quiz on prompt engineering techniques" finishes the module, which follows "Prompt evaluation" in the course at academy.claude.com.